Imagine a tool that lists an enterprise's groups through the Compliance API and then lists the members of each one. Its two steps fall under separate read scopes. Groups belong with organizations, roles, and effective organization settings, which require `read:compliance_org_data`. Group members belong with chats, files, projects, project attachments, sessions, and users, which require `read:compliance_user_data`. Both are scopes for a Compliance Access Key, created in claude.ai; a Console Admin API key receives a 403 on these endpoints.